**Where do deadlines, freshness notes and late policies go?**

A session deadline or a freshness note must be authoritative, but it shifts too frequently to belong in the cached prefix of a Claude Messages API request; a tool-availability change has the same profile. A related problem arises when an agentic session with dozens of cached turns needs a different persona or a new rule such as "from now on, write all SQL as parameterized queries." Both cases fit a mid-conversation system message, a message with `role` `"system"` appended to the history on a supported model like Claude Fable 5.2.